`deployment_run.*` webhook events in Claude Managed Agents (beta) concern deployment runs, the records written for each scheduled or manual attempt to trigger a deployment. Such an event carries the run's ID in `data.deployment_run_id`. A handler can place that value in the path of GetDeploymentRun to retrieve the record:

```
GET /v1/deployment_runs/{deployment_run_id}
anthropic-beta: managed-agents-2026-04-01
```

The retrieved record holds either the `session_id` of the created session or an `error.type`.